Months ago, Lucía gave a data-import service account the `workspace_admin` role in her retail company's forecasting workspace. The migration is finished and she wants to lower its access. Her plan is to take the account out and add it back with a different role.

A single request covers it. When a service account is already an explicit member of a workspace, calling the Claude API's beta endpoint `POST /v1/organizations/workspaces/{workspace_id}/service_accounts` for it replaces the existing `workspace_role` with the value in the request. Lucía sends the same `service_account_id` with `"workspace_role": "workspace_user"`, and the new role takes the place of the old one. The same behavior calls for care in scripts, because adding an existing explicit member again overwrites whatever role it held. She authenticates with an `org:admin` OAuth access token, as Admin API keys are not accepted.